Claude Fable 5.1, used as an advisor that a Claude Opus 5.5 executor could consult, added $1.55 USD per attempt in consultation costs on Anthropic's internal agentic-coding benchmark. The advice returned almost none of that amount as savings. With the advisor, the executor's own cost at `high` effort was $1.36 USD per attempt, and Claude Opus 5.5 alone at `high` cost $1.38 USD. These runs of the 370-task benchmark took place September 19 to 20, 2026.